**Q: Flexpa connector for Claude: how does it get my record, and in what format?**

You authorize access first. After that, the Flexpa connector for Claude retrieves your health record directly from the source that holds it and returns it as one normalized FHIR record, FHIR being the format that Flexpa uses for the combined result.

The order matters here: retrieval follows your authorization. What comes back is a single record, and Flexpa normalizes it so that the same questions work across the different places your data comes from. Flexpa, a health data interoperability company, also says in its Claude marketplace listing that you can revoke that access at any time.